**What Claude can call through the JetBrains plugin**

Before approving the Claude Code plugin for the company's IntelliJ IDEA users, an engineering manager asks whether it lets Claude run code through the editor. She has seen it open diffs and read selections, so she expects a long tool list.

The plugin's local MCP server, named `ide`, hosts several tools, but only one is visible to the model. Hooks see it as `mcp__ide__getDiagnostics`, and it is read-only: it returns the errors and warnings shown in the editor. The JetBrains plugin does not expose a code-execution tool to the model.

The other tools are internal RPC that the Claude Code CLI uses for its own interface, such as opening diffs and reading selections. They are filtered out before the tool list reaches Claude. A separate risk remains: in `acceptEdits` mode, Claude Code may be able to modify IDE configuration files that the IDE can execute automatically.